It is late evening and Jonas, the on-call site reliability engineer for a ticketing service, sees response times climbing. He suspects the CockroachDB cluster but cannot yet tell whether data is unevenly spread, whether one kind of statement is to blame, or whether something running right now is causing it.

Each of those suspicions has a counterpart in the observability and diagnostics skills of the CockroachDB plugin for Claude Code. According to the plugin's marketplace listing, this domain covers range distribution analysis, statement and transaction fingerprint profiling, and live SQL activity triage. Observability and diagnostics is one of 9 operational domains across which the plugin's 22+ structured skills are arranged. The listing also suggests a related prompt that Jonas could use once he has found a suspect: "Analyze the EXPLAIN plan for this slow query and suggest indexes".